**How do I tell what Anthropic's approval actually includes for a customer in Enterprise Frontier Safeguards? Is it just a yes or no?**

The approval is broken down by feature. Retrieve the customer's user profile with `GET /v1/user_profiles/{id}` and read `features` inside `programs.efs`, the object that reports Enterprise Frontier Safeguards (EFS) status. It has four entries, `data_retention_exemption`, `cmek`, `storage`, and `human_review_exemption`, and each carries its own `status` of `active` or `inactive`. An approved profile looks like this:

```json
{
  "status": "active",
  "features": {
    "data_retention_exemption": { "status": "active" },
    "cmek": { "status": "active" },
    "storage": { "status": "active" },
    "human_review_exemption": { "status": "active" }
  }
}
```

Each feature is an object with a `status` string, so compare that string instead of treating the feature as a boolean.